**One app, quick lookups and deep research. Same `max_uses` for both?**

*Our product has a "quick fact" box and a "compare companies" mode, both using Claude's web search tool through the Messages API. I planned one global value.*

Separate values fit better, because the two workloads differ a lot. A single-fact query typically takes 1–3 searches. Comparative research, or research across multiple entities, can take 10 or more. A cap sized for the fact box could cut the comparison mode short.

`max_uses` sits on the tool entry of each request and limits searches in a single turn, so each mode can send its own number. Leave some headroom, since failed searches count against the limit too.